To prevent corruption of a Claude Code plugin's settings file during an update, a bash script should put the new content in a separate file and then swap it in with one atomic move. Three lines do this. `TEMP_FILE="${FILE}.tmp.$$"` names the temp file, `sed "s/^field_name: .*/field_name: $NEW_VALUE/" "$FILE" > "$TEMP_FILE"` writes a copy with the changed field, and `mv "$TEMP_FILE" "$FILE"` replaces the original. The parsing reference of the plugin-settings skill in the plugin-dev toolkit lists this under "Atomic Updates" and says to always use it for `.claude/plugin-name.local.md` files.